**Tutorial: getting a hackathon team its own Claude Platform workspace**

An internal hackathon needs Claude API usage kept apart from regular projects. A workspace, a separate area inside the organization, does that. This tutorial uses the Claude Console.

**1. Find an organization admin.** Nobody else can create a workspace. Participants who are organization users or developers also can't put themselves in it; an admin adds them.

**2. Create it.** The admin goes to the Workspaces page at `platform.claude.com/settings/workspaces`, where workspaces are created and managed, and clicks **Create workspace**. On `platform.claude.com/settings/workspaces/new`, they type the name "Hackaton", pick a color that makes the workspace easy to spot, and click **Create workspace** to finish.

**3. Fix the typo.** The name is misspelled, and it can be corrected. Select the workspace from the list, open **More actions** (three dots), choose **Edit details**, enter "Hackathon" and save. Take care in this menu, since it also holds **Archive workspace**, which can't be undone and archives the workspace's Developer API keys. The default workspace is different: it can't be renamed, archived or deleted.

**4. Bring in the participants.** On the Members page (`platform.claude.com/settings/members`), click **Add to workspace**, then select Hackathon, the organization member and a workspace role such as Workspace Developer. Clicking **Add to workspace** again confirms it. Repeat for each participant.

**5. Have everyone switch over.** Each participant opens a page tied to a workspace, for example Files at `platform.claude.com/files`, and chooses Hackathon from the workspace picker in the sidebar.